**At what position in the prompt does a newly found tool show up with Claude's tool search: up top with the other tools, or later?**

Later, inside the conversation. The Claude API leaves deferred tools, the ones marked `defer_loading: true`, out of the system-prompt prefix altogether. When Claude discovers one through tool search, the API appends a `tool_reference` block inline in the conversation. It then expands that block into the full tool definition before passing it to Claude.

Take a deferred `get_weather` tool. At the start it is absent from the prefix. After a search for `weather` finds it, a reference to `get_weather` is added inline and expanded there. All of this is handled internally, and your request still lists `get_weather` in full in the `tools` array.